Guests text a hotel's concierge bot around the clock, and at 2 a.m. a scheduled job condenses the day's reviews for management. Both use the Claude API under the same key, so the developer reports one average cost per task and plans one list of savings.

That average means nothing. An interactive path and a nightly job are different workloads even on one key; in a Claude API cost audit they are called traffic classes and are noted while establishing scope. Each class gets its own cost profile, its own ranking of cost levers, and its own validation.

For the hotel, this yields one baseline for an answered guest conversation and another for a finished review digest. Quality checks split the same way, since an eval validates only the class it covers: tests of the concierge bot do not clear a model change in the digest job.